During a sales review, Claude drew on an account executive's connectors in a meeting. Afterward the revenue operations lead filters the organization's analytics on the meetings value and does not find that activity. He asks where it went.

In the Claude API's beta Analytics API, the product value `claude_meetings` in `BetaAnalyticsProductFilter` covers work that Claude Meetings runs for the organization rather than for a user account. Other Claude Meetings usage is treated differently: it is reported as a member's own usage and not under `claude_meetings`. Claude using a member's connectors in a meeting is an example of that other usage.

He should look for the activity in the account executive's own usage. Filtering on `claude_meetings` will not show it, because it counts as the member's usage rather than work run for the organization.